# How to request fast mode on Claude Models on Google Cloud (Anthropic managed)

Fast mode is selected with the `speed` request field. On Claude Models on Google Cloud (Anthropic managed), the Google Cloud platform that Anthropic operates, it is one of the features whose availability differs from the first-party Claude API. Most other features simply match the first-party API.

**Step 1: check the model.**

- Claude Opus 5.5 has fast mode in Messages API requests and in Managed Agents. It is the only model with fast mode in Managed Agents on this platform.
- Claude Fable 5.2 and Claude Mythos 5.2 have it in Messages API requests.
- Claude Opus 5 doesn't have it here. Its fast mode exists only on the Claude API, in both Messages and Managed Agents.
- Claude Opus 4.6 returns a 400 when the request carries `speed: "fast"`.
- Any other model is unconfirmed, so test before relying on it.

**Step 2: set the field.** For Claude Opus 5.5, add this to a plain Messages request body:

```json
{
  "speed": "fast"
}
```

Do not send the `fast-mode-2026-02-01` beta flag with it. Claude Opus 5.5 takes fast mode on this platform without that flag.

**Step 3: choose geography separately if needed.** The data residency parameter `inference_geo` is `"global"` by default here. US-only inference requires `"us"` on each request and costs 1.1x the price. The workspace's geo settings are read-only on this platform, so the choice belongs in the request.